Code shipped 30% faster by engineering teams, over 13,000 custom AI solutions built by staff in all departments, and 57,000 people actively working with generative AI: these figures describe one company at the time Anthropic wrote it up as a Claude customer. They belong to TELUS, a communications technology company headquartered in Canada, and appear in Anthropic's TELUS customer story.